People reach their agency's identity provider during Claude for Government sign-in by being sent there, not by starting there. If an administrator is telling members how to sign in once single sign-on is connected, the instruction is to open one of the Claude apps or the web portal first, because sign-in has to begin in one of those places.